# Gateway setup compared: Claude Code and the Claude Office add-ins

Organizations can deploy Claude for Excel, PowerPoint, Word, and Outlook through an LLM gateway, Amazon Bedrock, Google Cloud Vertex AI, or Microsoft Foundry, without individual Claude accounts. A team that already routes Claude Code through a gateway will find four differences.

**Where credentials live.** Claude Code keeps them in the OS keychain or in environment variables. The Office add-ins keep them in browser localStorage, inside a sandboxed iframe.

**How authentication is configured.** Claude Code relies on environment variables, a settings file, or helper scripts. For the add-ins, the method follows the connection path:

- Gateway: manual entry in the add-in UI.
- Bedrock, keyless Foundry, and Entra gateways managed from the Enterprise Admin Console: Microsoft Entra ID.
- Vertex AI: Google OAuth.
- Foundry with a key: an Azure API key.

**How tokens are renewed.** Claude Code supports helper scripts for rotation. The add-ins refresh automatically, using a bootstrap endpoint (an endpoint that supplies the gateway configuration) for gateways, Entra ID for the Entra paths above, or Google OAuth for Vertex AI. One exception matters: a gateway token entered by hand in the add-in UI is not refreshed, so its rotation requires signing out and back in.

**Where custom model names come from.** Environment variables set them in Claude Code. An add-in whose manifest uses `gateway_api_format: anthropic` reads them from the gateway's model list.